**After setting `display`: rules for the interface**

`display`, set to `"summarized"` or the beta `"updates"` inside `thinking`, makes Claude Opus 5.6 return summaries through the Messages API. The interface then walks the response in order and renders each `text` block along with each `thinking` block that isn't empty. The summaries differ from the model's original wording, so restrict them to display. Separately, a developer can prompt Claude Opus 5.6 for progress updates.